Holding `claude-opus-5-6` to no more than one tool call in Python leaves the tool definitions and the messages untouched. In the example, `tools` is an existing list of tool definitions. The response contains either a single tool call or a plain text answer, never several calls.

```python
client = Anthropic()

response = client.messages.create(
    model="claude-opus-5-6",
    max_tokens=1024,
    tools=tools,
    tool_choice={"type": "auto", "disable_parallel_tool_use": True},
    messages=[
        {"role": "user", "content": "What time is it in New York and Los Angeles?"}
    ],
)
```

The limit comes from the Claude Python SDK's `tool_choice` argument, with type `auto` and `disable_parallel_tool_use` set to `True`.